**Decision guide: which RocketReach approach fits your prospecting question?**

RocketReach, a connector in the Claude marketplace, says in its listing that it searches 700M+ professional profiles and 60M companies to power sales prospecting, lead generation, recruiting, enrichment and research. For sales work, what you already know decides how to ask.

**You know the company but not the person.** Ask Claude to use RocketReach to find the right individual at that company. The connector can supply that person's email address and phone number.

**You know the type of buyer but no names.** Build a prospect or lead list. Describe the people by title, seniority, department, location, skills and years of experience, and describe their employers by company size, revenue and industry. A request could combine a seniority level and a department with an industry and a revenue range.

**You care about timing.** Prospect on signals, which are events or indications of interest that point you toward certain targets. RocketReach names four:

- companies hiring for specific roles
- company news, with funding as an example
- people who recently changed jobs or were promoted
- buyer intent

**You plan to rely on buyer intent.** Check your plan first. RocketReach attaches a condition to this one signal: intent depth depends on your plan.

The approaches can be combined. A signal might surface a company that is hiring for a particular role, and the first approach then gives you a named contact there with an email address and phone number.